Before capping the length of her planning model's answers, the developer of a podcast show-notes tool has a worry. If the model doesn't know about the limit, it may run into it halfway through its most useful point. She starts looking for a way to tell it the budget herself.

With the Claude API's advisor tool (beta), the server handles this. The tool lets an executor model consult a higher-intelligence advisor model, and its optional `max_tokens` field bounds the advisor's thinking plus text per call. When the field is set, the server emits a remaining-tokens budget block in the advisor's prompt so that the advisor shapes its output toward the cap.

```json
{"type": "advisor_20260301", "name": "advisor", "model": "claude-opus-5-6", "max_tokens": 2000}
```

If the advisor still reaches the cap, the result block carries `stop_reason: "max_tokens"`.